A base64 source places the encoded PDF inside a Messages API request to Claude, and it is the option for a file stored on the local system or one without a URL. A URL source is its counterpart for PDFs already hosted online. The platform determines which kinds can be used. In Python, a local file is encoded like this:

```python
import base64

with open("document.pdf", "rb") as f:
    pdf_data = base64.standard_b64encode(f.read()).decode("utf-8")
```